A book club organizer has enabled her club's group chat for the assistant. Members tag a name, see it highlighted on screen, and get no response.

The cause is that iMessage has no structured @mentions. The `@Name` highlight in a group chat is presentational styling, and nothing in `chat.db`, the Messages database, marks it as a mention. The iMessage channel plugin for Claude Code reads that database, so it has no mention to detect. With the default `requireMention: true`, the only trigger is a match against `mentionPatterns`, a list of case-insensitive regular expressions.

At least one pattern should be set before opting a group in, or no message will ever match:

```
/imessage:access set mentionPatterns '["^claude\\b", "@assistant"]'
```

With these patterns, a message that begins with the word "claude" or contains "@assistant" counts as a mention.